The Anthropic account team supplies the upgrade steps for any Claude Enterprise MCP tunnel that runs a `3.0.0-alpha` release of the chart. Contact the team first, before doing either of two things: creating a token for the tunnel or starting the upgrade. The reason is that alpha releases use different values and different image names, so the upgrade needs the steps that the team provides.